# Version notes: imported projects in Claude Desktop on 3P

Several behaviors around claude.ai imports into Claude Desktop on third-party (3P) depend on the installed version.

| Version | Behavior |
|---|---|
| Before 19.9903.0 | A project's page uses **Context** and **Memory** headings. Folders are listed under **Context**, and the **+** beside it matches **Add** next to **Folder** in later versions. |
| 19.9903.0 or later | The page shows **Instructions**, **Memory**, **Scheduled**, and **Folder** rows with the project's tasks and chats. |
| 20.3155.0 or later | A **Files** row lets you add files to the project. |
| 20.24353.0 or later | A claude.ai project with a main chat and threads is imported. **Remove** deletes a project's memory notes along with the project. |

**Threaded projects.** From 20.24353.0, such a project becomes an ordinary project in which the main chat and every thread are separate chats. Older versions skip it. The export itself may also omit some of these projects, for instance those shared with other people. Confirm that each one arrived, and save anything you need from claude.ai by hand.

**Removing an import.** **Remove** is under **Import history** in **Settings > Import & export**. Before 20.24353.0, order matters: delete a project's unwanted notes first, because the app stops showing them once the import is removed. Imported memory that sits outside projects survives removal until you delete those notes.

**Reaching the project's page.** On the **Projects** page, a card with a **Folders and tasks** link beneath it opens the project's chat, so use the link to reach the page. A card without that link opens the page directly.